**The February 16, 2027 plan mode change: affected sessions**

From February 16, 2027, in Claude Code v2.1.348 or later, permission prompts can replace the auto mode classifier's review of shell commands in plan mode for:

* Sessions on a cloud provider, such as Amazon Bedrock, or a Claude apps gateway
* Sessions where you turn off feature-flag fetching with an environment variable set outside the repository's settings files
* VS Code extension sessions with VS Code's telemetry setting off

Exceptions exist, such as entering plan mode directly from auto mode.